Sending 22 tools to Claude Haiku 5.5, all with `strict: true`, goes two over the cap of 20. Removing `strict: true` from two of them brings the count to 20 while all 22 tools remain in the request, since non-strict tools are not counted. The cap is the strict tools per request limit, one of the structured outputs complexity limits that govern Claude 5.5 and earlier models as well as Claude Mythos Preview.